A video transcoding service prints a log line every few seconds. Its developer wired each line straight to Claude while the job ran, and the request count climbed into the hundreds for a single upload.

The job is an async tool call on the Claude API, and each log line went out as a progress update, meaning a `tool_result` with `"status": "running"` sent while the work continues. Every such update costs one request and one response from Claude. Forwarding 200 lines separately means paying that cost 200 times.

The fix is to buffer. The application collects whatever output arrives between two requests and sends all of it as one block. If twelve lines pile up before the next request, they travel together in the `content` of a single running result, along with the job ID and wording that says the job is still going.